**After I approve a custom tool call in Claude Managed Agents, can I execute it right away?**

*My C# loop sends "allow" and then runs the tool on the next line. A reviewer flagged it.*

The reviewer is right, because a confirmation that is only queued can still be dropped. Wait until the server echoes it on the stream as a `BetaManagedAgentsUserToolConfirmationEvent` whose `ProcessedAt` is not null and whose `Result` is "allow". Hold allowed calls in a dictionary keyed by call ID, and remove each by `echo.ToolUseID` before running it.

```csharp
Dictionary<string, BetaManagedAgentsAgentCustomToolUseEvent> approved = [];
// On allowing a call: approved[call.ID] = call; then send the confirmation.

// For each stream event e:
switch (e.Value)
{
    case BetaManagedAgentsUserToolConfirmationEvent echo when echo.ProcessedAt != null:
        if (approved.Remove(echo.ToolUseID, out var confirmed) && echo.Result == "allow") await Run(confirmed);
        break;
}
```

Here `Run` is your function that executes the tool and sends its result through the beta events API.